Claude Sonnet 5 costs $2 per million input tokens and $10 per million output tokens on the Claude API, and this is now its standard price. At launch, Anthropic announced the $2/$10 rate as introductory pricing running through August 31, 2026. An increase to $3 per million input tokens and $15 per million output tokens had been scheduled for September 1, 2026, but that increase will not occur.